Marcus, a sales manager, has been recording voice memos on his phone and retyping them as requests to Claude in Outlook. He can skip the phone entirely. Claude for M365 offers dictation, which takes spoken words as a prompt, and starting it takes one click. Marcus finds the microphone icon on the right side of the chat input and clicks it. Two signs confirm that the add-in is ready: the placeholder text in the input changes to "Listening..." and the microphone button highlights. At that point he can begin speaking. The same click starts dictation in Claude for Excel, PowerPoint, and Word. It works for Marcus because he uses desktop Outlook and his company uses direct Claude authentication; Office on the web and third-party platform connections don't support dictation.